The head of a small in-house legal team thinks too many minor issues are reaching her desk and wonders where the line is set. For the commercial-legal plugin in Anthropic's claude-for-legal repository, the calibration for what warrants escalation is not in the escalation-flagger skill. It lives in the team's practice profile:

```
~/.claude/plugins/config/claude-for-legal/commercial-legal/CLAUDE.md
```

When the skill assesses a contract term, it directs Claude to check three things in the playbook there: the stated position, the fallbacks, and the "automatic escalation regardless of dollar value" list. A term clearly within the fallbacks stays with the reviewer, while one clearly outside them or on that list goes up. To change how much reaches her, she would adjust the thresholds in the playbook.